# Help Desk Case: Reconnecting Microsoft 365 to Claude

**Ticket.** Daniel clicked "Disconnect" on Microsoft 365 in his connected services last month. He wants his work account back in Claude's Microsoft 365 connector and asks whether an admin must approve it again.

**First reply.** Disconnecting removed Claude's access to his Microsoft 365 data. Reconnecting needs no admin reapproval as long as the admin's consent is still active. The technician lists the steps: find Microsoft 365 in the list, click "Add," choose "Work or school account" if asked, and sign in with that account.

**First attempt fails.** Daniel had picked "Personal account," and a work or school account can't sign in that way. He tries again with "Work or school account."

**Second attempt fails.** The technician works through the usual checks. Daniel's Microsoft 365 license is active, tenant-wide consent is granted, and no organizational policy is holding up third-party app access for IT approval. Daniel disables the ad blocker and privacy extensions that might block authentication popups, clears cookies and cache, and tries a different browser.

**Third attempt loops.** Microsoft keeps asking Daniel to verify and sends him back to sign in. That pattern suggests a Conditional Access policy may be blocking the connection, so the technician passes the ticket to the Microsoft Entra admin.

**Closing note.** Daniel also asks about his phone. Once Microsoft 365 is connected to his Claude account, he can use it on Claude for iOS and Claude for Android as well.